One point above the pre-registered quality floor can be luck. In a measured Claude migration on a frontier-hard eval, the first tier probed passed by exactly that margin at medium effort, then scored 6 of 20 on a later run with nothing changed. Accepting a lucky pass is costly, since it fixes the cost to beat and can prune the true winner. The model × effort walk guards against this with its promotion rule: a second run before any cell whose margin lies inside the noise bar becomes the incumbent.